Freelance consultant Hiro remembers making a client deck with Claude last week, but scrolling through old chats hasn't turned it up. He also wants a quicker way to begin the next one.

His deck is an artifact, a piece of work Claude makes that you can edit, revisit, and share. Everything you make is saved to Artifacts at claude.ai/artifacts, so it can be found again from any conversation. There Hiro can view all his artifacts in one place, organize them, and start a new one from a template.

Templates, such as Slides or Docs, are starting points for work you'll share with others. Claude offers three ways to start from one:

1. Ask for it in any chat.
2. Select "Output" in the message box and choose a template.
3. Pick one in the Artifacts tab.